# Test plan for a message thread client

This plan covers a client for message threads (beta) on the Claude Messages API. A *create* request starts a server-held conversation, and a *continue* request extends it.

**Request shape**

1. A continue body holds only the messages added after the previous response, together with this field:

```json
"thread": {"type": "continue", "previous_message_id": "<previous response id>"}
```

2. The keys `system` and `tools` are absent from that body. Check the serialized JSON, because a serializer that writes an unset field as `null` triggers a 400.

**Ordering**

3. After each turn, the client saves the newest response `id` and uses it next.
4. No code path, including "regenerate" buttons, continues the same `id` twice or continues an older one. Threads are append-only, and an `id` accepts one continuation.

**Failure handling**

5. A 404 with `error.details.error_code` equal to `"thread_not_found"` starts a replay of the full conversation. The client must not depend on a stated reason, as the API supplies none.
6. A 404 for an unknown model does not start a replay. The client inspects `error_code` first.
7. The replay path is exercised for the known causes: an expired thread, a previous turn that the API didn't store (a fallback model wrote it, or it ended in a tool call truncated by `max_tokens`), and new content that the stored conversation can't take, such as its first image.

**Identity**

8. Create and continue requests share one API key and workspace, and on Claude Platform on AWS one IAM role or user. A change of organization, workspace, user or service account can produce `thread_not_found`.